Users of a Claude app are waiting too long for replies, and the developer wants them faster without worse answers. An eval made with the claude-api skill's `/claude-api build-eval` supplies reviewed inputs, a grading method and a baseline score. Because that eval was built to cut response time while quality holds, the command to move on to is `/claude-api latency-optimize`.